**I keep mixing up which fields go in which request when setting up a code reviewer on Claude Managed Agents with curl. Can someone sort them?**

There are two requests, sent in order, both with the `anthropic-beta: managed-agents-2026-04-01` header.

The first is `POST /v1/agents`, which defines the reviewer. Its body holds `name`, `model`, `system` and `tools`.

The second is `POST /v1/sessions`, which starts a run. Its body holds `agent` (a reference to what you just created), `environment_id`, `async_tools`, `title` and `resources` (for example, a GitHub repository to mount).

A session needs an agent that already exists, so the order cannot be swapped. If one run needs a different `model`, `system` or `tools`, the `agent_with_overrides` form of `agent` overrides them for that session only.